An engineering lead has gone through several Jupyter tutorials on Anthropic's hosted agents and now wants a complete application that her team can run. She searches the tutorial folder and finds notebooks instead.

That is how Anthropic divides the material on Claude Managed Agents, its hosted runtime for stateful, tool-using agents. The `managed_agents` directory of the GitHub repository anthropics/claude-cookbooks holds notebooks. Full runnable apps built on Managed Agents are in a different repository, anthropics/claude-quickstarts, in its `managed-agents` directory:

https://github.com/anthropics/claude-quickstarts/tree/main/managed-agents

The two directory names are spelled differently. The notebook directory in claude-cookbooks uses an underscore, and the app directory in claude-quickstarts uses a hyphen. For full apps such as the Slack and Linear bots or the Sentry triage agent, she goes to claude-quickstarts.